**Q: Copied my Safety Cases filter style to another endpoint and it failed**

`updated_at[gte]` works for me on the Safety Cases API, so I assumed brackets were the house style for the whole Claude Compliance API. Wrong?

**A:** Safety Cases is the exception. Its range filters use brackets, while the rest of the Compliance API uses a dot and rejects the bracket form with a 400 `invalid_request_error`. Array filters are a separate matter and end in an empty `[]`.

| Filter | Spelling |
| --- | --- |
| Range filter, Safety Cases API | `updated_at[gte]` |
| Range filter, other endpoints | `created_at.gte` |
| Array filter | `activity_types[]` |

Check the endpoint's Compliance API reference page for the parameter names that it defines.